`max_tokens` in the Claude Messages API has to cover both Claude's thinking and its answer. Long thinking can use the entire limit before the answer starts, which leaves the answer cut off. Two fixes apply: raise the limit, or lower effort, the setting for how readily and deeply Claude thinks. The SDK spelling varies: `maxTokens` in PHP, `.maxTokens()` in Java, and `MaxTokens` in C# and Go.